**Q: A tutorial I'm following sets `budget_tokens` for Claude's reasoning. Is that still the approach for Sonnet 5.6 or Haiku 5.5?**

A: That tutorial describes extended thinking, the manual mode on earlier Claude models where you set a thinking budget yourself with `budget_tokens`. Claude Sonnet 5.6 and Claude Haiku 5.5 use adaptive thinking, as do Claude Opus 5.6 and Claude Fable 5.2. With adaptive thinking, the model chooses how much to think, and you steer it with the effort parameter. There is one difference within the group: thinking is marked "always on" for Claude Fable 5.2, Opus 5.6 and Sonnet 5.6, while Claude Haiku 5.5 is listed as adaptive without that label.